A login popup 400 wide and 380 high is what Zoom's Meeting SDK Web Client View uses unless the `loginWindow` object passed to `ZoomMtg.init()` says otherwise. Other settings in the Zoom plugin's Client View skill follow the same pattern: a custom invite URL format goes in `inviteUrlFormat`, the path to helper.html in `helper` (both empty strings by default), the page for external links in `externalLinkPage`, the endpoint for ZFG environments in `webEndpoint`, and the displayed meeting info in the string array `meetingInfo`.

```javascript
ZoomMtg.init({
  leaveUrl: '/meeting-ended',
  helper: '',
  inviteUrlFormat: '',
  loginWindow: {width: 400, height: 380}
});
```